A smart-home assistant can be reached from a phone and a kitchen display, both sharing one conversation. Sometimes the display replies from a stale position. Sometimes both devices send at nearly the same moment. Either way, one call gets a 400.

The assistant uses message threads, a Claude Messages API beta (header `message-threads-2026-08-12`) in which each request continues from an earlier response through `previous_message_id`. Each response `id` can be continued only once, so both errors point to a different `id`.

On `thread_already_continued`, the device should continue from the latest response `id`. If it never received that `id`, it replays, meaning it sends the full conversation in a new create request.

On `thread_continue_in_flight`, it should wait for the other request and continue from that request's `id`, or replay.

Neither error uses tokens or changes the thread.